While building an activity log for a warehouse inventory agent, a developer notices an oddity. Some messages he sends come back with no completion time, yet the results of his stock-lookup tool always come back already stamped, and he suspects a bug in his logging. The behavior is expected in Claude Managed Agents (beta). Each event in a session's history carries `processed_at`, a timestamp set when the event finishes processing, and an event you send has it `null` (`None` in Python) while it is queued behind earlier events.

Three event types are exceptions: `user.define_outcome`, `user.custom_tool_result` and `user.tool_result`. These are processed on receipt, so the session echoes them back with `processed_at` already populated. His lookup results are `user.custom_tool_result` events, which explains the stamp. The log needs a "queued" state for events like `user.message`, and it can skip that state for those three types.